Take the twelve models that get SDK refusal retries on the Claude API, drop the three Claude Mythos versions, and you have the list for Claude Platform on AWS. That leaves three Fable models (5.2, 5.1, 5), three Opus models (5.6, 5.5, 5), two Sonnet models (5.6, 5.5), and Claude Haiku 5.5. For these nine, the platform offers client-side fallback, the retry middleware that you set on the SDK client, as a beta feature of the Messages API.